**Adding the advisor tool to an existing Go service: which call changes?**

*All our Claude requests go through one wrapper around the regular messages method. Product wants the advisor tool. Can I drop another entry into the same code path?*

The advisor tool needs a beta path. In the Anthropic Go SDK it is declared with `BetaAdvisorTool20260301Param`, a struct in the beta namespace, and the request is sent with `client.Beta.Messages.New`. If your wrapper calls `client.Messages.New`, route advisor requests through the beta method instead.

The `Beta` prefix marks the difference from a param such as `CodeExecutionTool20260521Param`, which is non-beta and runs on `client.Messages.New`. The advisor's name otherwise follows the usual convention for Anthropic-defined tools: a version suffix, `20260301`, followed by `Param`.